**Q: I'm about to ask Claude to draft a Zoom skill for me. Any advice on going about it?**

The contribution guide for the Zoom plugin in anthropics/knowledge-work-plugins gives four tips for working with Claude. Be specific: its example prefers "Create a use case for RTMS audio streaming to S3" over "write about RTMS". Provide context by sharing relevant existing skills as examples. Iterate, which means reviewing drafts and asking for improvements. Finally, verify, which the guide words as "Always cross-check AI-generated content with official sources". The word "always" makes that last check apply to every draft.